**A colleague asked which API version my `ant` call used. I never chose one.**

*We're comparing results from listing agents. My command was just `ant beta:agents list`, so I told her there was no version involved. Was that right?*

No, a version was sent even though you typed none. In the example `--debug` trace of the `ant` CLI for listing agents, a beta resource, the command line has no version argument and the request still contains this header:

```text
Anthropic-Version: 2026-10-21
```

To answer her from your own machine, run `ant --debug beta:agents list` and read the `Anthropic-Version` line on stderr. Take care not to quote the neighboring `Anthropic-Beta: managed-agents-2026-04-01` line, which is the beta header and has a separate date.